To steer how Claude responds through the Messages API, a developer writes the guidance into the prompt instead of setting request parameters for it. A 400 error that appears on every model once an application moves to API version `2026-10-21` or later can come from one of those parameters still being in the request. The ones to remove are `temperature`, `top_p` and `top_k`.